CDC systems, Epic Cosmos, wastewater monitoring and Google Health Trends are four of the inputs behind one public health plugin in the Claude marketplace. By the plugin's own description, signals from these and further unnamed inputs are synthesized into harmonized US surveillance data covering states and counties. The plugin that combines them is PopHIVE, which provides data from the Yale School of Public Health.